**Q: I assume the "quick draft" is quick because it skips the standards research. Is that so?**

That's mistaken. Anthropic's k12-lesson-differentiation skill says the draft is built on Steps 2–3, "never instead of them." Before sketching anything, Claude must run Step 2 (grounding in standards) in full, including every Learning Commons Knowledge Graph call exactly as written, and Step 3 (the eight differentiation rules). A draft sketched without the Step 2 grounding is counted as a critical failure. What the draft leaves out is document production: it is chat text only. The teacher plan and three tier documents are made at Step 5, in the turn when the teacher gives the go-ahead.